**Could separate sub-paths under one prefix keep our billing group and our support group out of each other's vault credentials? We self-host Claude Managed Agents and store those secrets in HashiCorp Vault.**

Sub-paths won't isolate them. The prefix is the name space that you reserve for the server in the `secret_store` settings, and the server has a single identity that can read every secret under it. That holds for all four supported secret managers.

When two groups must be unable to reach each other's credentials, run one deployment per group. Each deployment needs two things that it shares with nobody: an identity of its own, and a prefix of its own (or, on Azure Key Vault, a key vault of its own).